A Slack guest among the people in a group DM can stop Claude from replying, depending on the guest setting an admin chose. Opening another group DM that leaves the guest out is one fix, and raising the guest setting with the admin is the other. The Claude Tag reply that identifies this cause is "Claude doesn't respond in channels that include guests."